**I've read that the unified Claude beta works on mobile as well as desktop, but that some organizations were left out at launch. Have I got that right?**

That's correct on both counts. The beta of unified Claude, which puts chat and Cowork in one place, is available on web, desktop and mobile for Team and Enterprise organizations. As of Anthropic's October 8, 2026 announcement, however, it wasn't yet available to organizations that use any of three things: HIPAA, customer-managed encryption keys (CMEK), or zero data retention (ZDR). An organization on a Team or Enterprise plan that used one of those could not join the beta at that point.